An HTTP 500 reading "Token generation failed" from the Zoom plugin's Server-to-Server OAuth Redis example means that an exception was thrown while getting the Zoom token or caching it; the exception's message appears in the `error` field. An HTTP 401 beginning "Authentication failed" means something different: the token result itself contained an `error`. Both responses can arise only after the cache had no token, and both are sent by the example's `tokenCheck` middleware.